Version seven of the prompt for an invoice-parsing tool came in a hair cheaper than version four, and so did version six. The developer, who runs the tool on Claude and scores it with an eval, wonders whether version eight is worth writing.

Prompt rounds in an eval-driven cost-reduction search have a two-part stopping rule. The incumbent is the best prompt so far, and the noise band is the spread the eval shows between runs. When two consecutive variants fail to beat the incumbent beyond that band, the editing stops. Separately, rounds are capped at about 3-4 per model.

Versions six and seven both landed inside the band, so neither counts as a win and version four stays. The developer has also passed the cap for this model. Wins from prompt editing come in rounds 1-2, which is why further variants are not worth their eval runs.